**`<sql>` tags in the Claude Cookbook Text to SQL guide**

The `<sql>` tag marks where the query starts and ends in Claude's reply. In the Claude Cookbook guide "Text to SQL with Claude" (September 23, 2024), the prompt asks for the SQL enclosed in these tags, so Python code can cut the query out and execute it:

```python
result = generate_sql(prompt)
sql = result.split("<sql>")[1].split("</sql>")[0].strip()
result = run_sql(sql)
```

Here `generate_sql` sends the prompt to `claude-sonnet-5-5` with the Anthropic Python SDK and returns the response text, while `run_sql` executes the extracted statement on the SQLite database and returns the rows through pandas.